**Q: I logged a contractor's time with Gusto's `record_time`. On re-read the hours are there but the clock times are blank. I'm treating that as saved. Fair?**

Yes. The connector notes in Anthropic's small-business plugin say that a contractor's re-read showing hours with blank clock times is success, and the entry should not be written again. Re-reading `list_time_records` is the way to confirm, because the native response carries no resulting hours.

The notes also set rules for `job_uuid` on native tracking. An `update` requires it. An `add` for a worker with several jobs refuses with `ambiguous_job` until one job is chosen. For a contractor, `job_uuid` is omitted.